Aisha's integration tests fail with connection errors in a fresh Claude Code cloud session. She is puzzled, since the environment's setup script, which runs before Claude Code launches, ends by bringing up her containers with `docker compose up`, and the first session worked.

Her later sessions start from the environment cache, which is a filesystem snapshot. It keeps what the setup script wrote to disk: installed packages, pulled Docker images and written files. Anything that was only running is lost, including a database the script started, a `docker compose up` stack or another background process.

The fix is to start those processes in every session. Aisha can ask Claude to bring up the stack, or use a SessionStart hook, which runs after Claude Code launches on every session, including resumed ones. Her images are already on disk thanks to the cache.